A question with a checkable answer shows whether a new setup works. Pick a document that you know is stored in SharePoint, ask Claude to find it, and see whether the reply matches what SharePoint shows. Before asking, link a work or school account, open a new conversation, and use the **+** menu to switch on **Microsoft 365**, listed under **Connectors** or **Plugins**. This is the read check to run on Claude's Microsoft 365 connector before telling members about it.